# Questions and Answers: "AI Fluency: Framework and foundations" on Claude Academy

**How long does the course take?**
Its listing shows 4 hours and 1 quiz.

**Is there a credential at the end?**
Yes. A completion badge can be earned, and learners who finish the course get the chance to take a final assessment.

**Does it explain how AI systems work?**
It does. By the end, a learner should be able to describe the workings of generative AI and large language models, along with what they are notably capable of and where they are limited.

**What do Automation, Augmentation, and Agency refer to?**
These are three ways of engaging with AI. Distinguishing among them is one of the course's learning outcomes.

**Under what license is the course released, and who owns it?**
The license is CC BY-NC-SA 4.0. The copyright, dated 2025, names Rick Dakan, Joseph Feller, and Anthropic.

**Did any outside body support the work?**
Ireland's Higher Education Authority supported it in part, through the National Forum for the Enhancement of Teaching and Learning.

**Was AI used to make the course?**
Yes, and an AI diligence statement discloses this. Claude 3.7 helped the authors develop the structure, design resources and exercises, and draft, critique, edit and rewrite content. All AI-generated and co-created material was validated, edited and curated by the human authors, who made every final decision and remain responsible for the content.